Sasha is migrating a sprawling legacy application, and her employer's Microsoft Foundry resource offers Opus 4.6. A friend whose company deploys Opus 4.8 says he gets a million tokens of context in Claude Code with no extra setup, and Sasha wants the same room.

The two versions differ. On Microsoft Foundry, Opus 4.7 and later run with the 1M token context window by default, while Opus 4.6 and Sonnet 4.6 reach it when `[1m]` is appended to the deployment name in the model variable. That variable is `ANTHROPIC_DEFAULT_OPUS_MODEL` for Opus 4.6 and `ANTHROPIC_DEFAULT_SONNET_MODEL` for Sonnet 4.6.

Sasha replaces the placeholder with her own Opus 4.6 deployment name and keeps the suffix:

```bash
export ANTHROPIC_DEFAULT_OPUS_MODEL='your-opus-deployment[1m]'
```

She then starts `claude` from her project directory.